**Building an allowlist of model IDs for customer-billed traffic. What's the full set Linked billing accepts?**

Linked billing, which bills Claude API requests to a customer's Claude organization and is in beta on the Claude API, supports these models:

- **Fable:** `claude-fable-5`, `claude-fable-5-1`, `claude-fable-5-2`
- **Mythos:** `claude-mythos-preview`, `claude-mythos-5`, `claude-mythos-5-1`, `claude-mythos-5-2`
- **Opus:** `claude-opus-4-5-20251101`, `claude-opus-4-6`, `claude-opus-4-7`, `claude-opus-4-8`, `claude-opus-5`, `claude-opus-5-5`, `claude-opus-5-6`
- **Sonnet:** `claude-sonnet-4-6`, `claude-sonnet-5`, `claude-sonnet-5-5`, `claude-sonnet-5-6`
- **Haiku:** `claude-haiku-4-5-20251001`, `claude-haiku-5-5`

That makes twenty IDs across five families. Requests that send `billing_policy` also need the beta header `user-profiles-billing-2026-10-01`. Behavior can change during the beta.